**How to read MCP and custom entries in a Managed Agents `tools` array**

The agent object from the Claude Managed Agents beta (`POST /v1/agents` with `managed-agents-2026-04-01` in `anthropic-beta`) mixes three kinds of entries in `tools`: `agent_toolset_20260401`, `mcp_toolset` and `custom`. These steps cover the last two.

1. **Branch on `type`.** The two kinds have different top-level fields, so decide which one you hold before reading anything else.

2. **For `"mcp_toolset"`, read the server name.** The string `mcp_server_name` tells you which MCP (Model Context Protocol) server the tools come from.

3. **Read its defaults and its per-tool list.** `default_config` is the resolved default configuration for all of that server's tools. Each item in `configs` describes one tool with `name`, a boolean `enabled` and a `permission_policy`.

4. **For `"custom"`, read the tool directly.** A custom entry is a single tool with `name`, `description` and `input_schema`:

```json
{
  "type": "custom",
  "name": "lookup_order",
  "description": "Look up an order by its number.",
  "input_schema": {
    "type": "object",
    "properties": {"order_number": {"type": "string"}},
    "required": ["order_number"]
  }
}
```

5. **Parse `input_schema` defensively.** It is a JSON Schema for the tool's input parameters, and its `type` is `"object"`. Both other fields are optional: `properties` is a map or null, and `required` is an array of strings or null.

6. **Check for a policy.** The sample entry has no `permission_policy`, which is valid for a custom tool and means `always_allow`.